"Why haven't we done this?" was the reaction shared by all the colleagues and customers who saw a demo of one marketer's ad tools, according to an Anthropic article dated January 26, 2026. The tools were a Figma plugin for creative variations and a workflow for Google Ads copy, both made with Claude Code. The person giving the demos was their builder, Anthropic growth marketer Austin Lau.